**Computer use prompting: tasks, examples and system-prompt tips**

Computer use, the Claude API tool that gives Claude screenshot, mouse and keyboard control of a desktop, performs better with three kinds of prompt material. First, define the task clearly and spell out each step explicitly. Second, when a task or UI interaction is repeatable, add example screenshots and tool calls that show a successful outcome. Third, when you keep hitting the same clear set of issues, or you already know which tasks Claude has to complete, write explicit tips or instructions for them into the system prompt. This advice covers models that support the tool, including Claude Opus 5.5.